**The `icons` field of `Implementation` (MCP 2026-07-28)**

`icons` is an optional field of `Implementation`, the interface describing an implementation in the Model Context Protocol (MCP) schema, version 2026-07-28. Typed `Icon[]`, it is a set of sized icons that the client can display in a user interface. Clients that support rendering icons MUST support at least `image/png` and `image/jpeg` (and `image/jpg`). They SHOULD also support `image/svg+xml`, which is scalable but requires security precautions, and `image/webp`.